**Competitive comparisons in Claude Cowork: the task and its setup**

One of the marketing use cases on Claude Academy is building a competitive comparison with Claude Cowork. Claude takes a competitor's materials, reads them against your company's positioning, and writes out where you win, where the competitor wins, and where the two of you draw. The work ends in two files: a PowerPoint deck for the sales team and an Excel workbook that holds a feature-by-feature matrix.

Two kinds of add-on support the task. The first is the Marketing plugin, a set of skills for drafting content, planning campaigns, holding brand voice and reporting on performance. Its `/competitive-brief` skill is the natural starting point, because it is already structured to read a competitor's public materials against your positioning and write the comparison brief. The same plugin includes `/campaign-plan`, which drafts a campaign brief from a goal. Installing the plugin is not a requirement. Where an admin manages plugins and has not yet made this one available, you skip it and describe the task in a plain prompt.

The second add-on is the connector, which lets Claude work directly with one of your systems. You add a separate connector for each tool that Claude should use, and permissions and access stay under your control. Three are suggested for this task:

- **Google Drive** supplies your positioning doc, your messaging framework and the last comparison deck, so that the new deck matches the old one.
- **Slack** reaches the #competitive channel, where the question came in and where the answer goes back.
- **HubSpot**, which is optional, adds win/loss notes and deal context, so that the comparison reflects what actually closes.